**Customer's key and bucket's key: two separate keys in EFS**

The customer's key is an encryption key that a platform's customer can choose to hold when they keep their own Amazon S3 or Google Cloud Storage bucket under Enterprise Frontier Safeguards (EFS) on Claude Platform. Supplying one is optional. It is a different key from the one that belongs to the bucket. Its protection begins when the key takes effect, so data written before that point is outside its coverage. A platform that registers such a key needs access to customer-managed keys as well as to EFS.